**Q: Does anyone at Zapier use Claude to prepare for conferences or similar events? How would that work?**

Reid Robinson, Zapier's Lead Product Manager of AI, does. Anthropic's Claude Enterprise case study says he uses Claude together with Zapier's MCP integration for strategic intelligence gathering. MCP is the Model Context Protocol, which connects Claude to Zapier's internal tools and data sources.

When preparing for an industry event, Robinson asks Claude to research the attendees using Zapier's CRM, its system of customer records, along with web search capabilities. This gives him instant context about customers and prospects that he would not otherwise know. The case study lists this under strategic planning and research, one of several ways Claude is used at Zapier.